A `values.yaml` file at a garden-center chain has two blanks that the engineer can't fill. She is preparing a Helm install so that claude.ai can reach a plant-inventory MCP server, and she asks the Owner where the values come from.

They come from the MCP tunnel itself, which an Owner of the Claude Enterprise organization creates. The Owner opens **Organization settings > Tunnels** at `https://claude.ai/admin-settings/tunnels`, clicks **Create tunnel**, and types a name. That name can't be changed later, so it deserves some thought.

The Owner then copies two values for the engineer. The **Tunnel ID** starts with `tnl_`, and the **Domain** looks like `abc123.tunnel.anthropic.com`. They fill the blanks like this:

```yaml
tunnel:
  id: tnl_01...
  domain: abc123.tunnel.anthropic.com
```